# Troubleshooting git and GitHub failures behind the self-hosted Agent Proxy

These entries cover Claude Code sessions on self-hosted runners that send their traffic through the Agent Proxy, which is in public beta.

**A `gh pr` command fails.** Those commands depend on GitHub's GraphQL API, and the proxy doesn't carry it. Give sessions access to GitHub's REST API so that Claude can open pull requests that way. Git over SSH also doesn't work through the proxy.

**`gh` has no access although `GH_TOKEN` holds a valid token.** For github.com and its subdomains, the proxy strips the `Authorization` header that the session sends, so the token in the variable grants nothing.

**`gh api` won't start, although a Bearer credential for `api.github.com` is saved in a bundle for the session.** Confirm that the GitHub CLI is installed in the runner image. The CLI needs some token to start, so set `GH_TOKEN` in the runner's environment to a placeholder such as `unused`.

**A push at the end of the work never reaches your git host.** Pushes made by the runner's `--push-outcome-on-release` flag or by a lifecycle hook don't pass through the proxy. The runner egress rule, which blocks traffic that skips the proxy, stops them. Have the session push its own work.

**Calls to tools named `mcp__github__…` fail.** These are the built-in GitHub tools. On runners that register through the proxy and don't use Anthropic-managed git (the git access claude.ai sets up for a session), Claude's calls to them fail, except calls that start or stop watching a pull request. This is expected. Keeping every runner in an environment configured that way is how you limit sessions' GitHub access through Anthropic.